Comparing what two uploads of a Claude Enterprise plugin contained cannot be done from the plugin object alone, since its descriptive fields reflect only the version being served. The Plugins API keeps a separate record per upload, and each record carries its own `display_name`, `description`, `manifest_version`, `content_scan`, `components` and `reach`. The files behind a record never change after that single upload. This immutable snapshot is called a plugin version.